**Q: I've been using Claude Code hooks for a while, and I remember that interrupting with a message meant PostToolUse hooks just never fired. Is that still how it works?**

That was the behavior before Claude Code v2.1.319. In those versions, `PostToolUse` hooks didn't start after you interrupted the turn with a message, and a hook that was already running was stopped.

From v2.1.319, if `Ctrl+Enter` ends the turn while a tool is running and that tool finishes, the hooks run on its result and have 10 seconds to complete. There are exceptions in which `Ctrl+Enter` acts as `Esc` and cancels them, such as when you queued a `!` command ahead of your messages. If your hooks never start after an interrupting message, check whether your version is older than v2.1.319.